A dependency map with 0 edges can look clean while being wrong. That happened in Step 1 of a Python to TypeScript test run, when the `--root` option was given the package directory rather than the repo root and no error appeared. To catch this mistake, a warning now fires whenever multiple files yield zero edges. The fix went into the depmap script of the Claude Code Migration Kit after its Run 1 on toml 0.10.2.